**Q: I want to show Claude one sample email for a single conversation in my project, but I'd rather not have it sitting among the project's reference files. Possible?**

Upload the sample directly during the conversation. A file uploaded in a chat inside a Claude project stays separate from the project knowledge, which is the shared set of documents Claude uses across all chats in the project. This is the way to give Claude context or an example without cluttering the knowledge base. Keep the distinction in mind when deciding where a file goes: material that every chat should draw on belongs in the project knowledge, while a one-off example like your email can go in the conversation.